Repeatedly asking Claude Code for a docs proofreader, test writer or security reviewer suggests the role should be defined once. Anthropic lists three conditions under which doing so works best: a specialist ought to be on hand for automatic delegation when a task matches, the work gains from restricted tools and a tightly scoped system prompt, or the setup needs sharing with a team or reuse across projects. A role defined this way is a custom subagent.